**Letting an agent divide work among many other agents**

Reviewing several hundred documents means many pieces of work whose results must be brought together. Since October 9, 2026, a Claude Managed Agents agent can handle this by writing a program that runs many agents phase by phase and then merges what they produce. The server executes that program in the background as a workflow run. Anthropic calls the capability dynamic workflows. It is in beta and uses the `managed-agents-2026-04-01` beta header.